**Q: I assume the Operations Command Center from Claude for Manufacturing pulls fresh numbers from the database whenever a supervisor opens it. Right?**

No. The Operations Command Center, the dashboard built by the morning-plant-pulse skill in Anthropic's Claude for Manufacturing plugin, is a static page. Every number is computed in code during the skill's run and written into the HTML, and opening the page never triggers a database read.

This design has two consequences. The page works for anyone it is shared with, since viewing it does not depend on reaching the database. And because all values are fixed when the run happens, the run's figures block covers every number that appears on the page.